Volunteers at a library describe a box of donated books aloud, and an intake tool turns the transcript into a JSON list. A box of twelve books yields a list with one entry. Each entry has `title`, `author` and, in last position, a long `condition_note`.

With JSON outputs, the schema-constrained responses of structured outputs on the Claude API, an array can end after its first item when each item's final property is long free text. Supported models such as `claude-opus-5-6` can show this, and `condition_note` fits the pattern.

Two schema edits address it. First, make `condition_note` required, and allow `null` for it, since a volunteer might say nothing about a book's condition. Second, list a short required property after it. Moving `author` below the note gives the order `title`, `condition_note`, `author`, so each item ends on a brief value.